# Troubleshooting SOX controls documentation in Claude Cowork

These entries cover drafting a process narrative, a risk and control matrix (RCM) and a flowchart, either by prompt or through a scheduled task that runs a custom skill such as `/controls-package`.

**The scheduled task can't reach the Controls folder on my computer.**
A scheduled task can use a local folder only when the computer is on and awake and the Claude desktop app is open. Check all of these for the scheduled time. Also confirm that Claude has access to the parent Controls folder, where process owners drop their walkthrough notes.

**I don't know where to create the schedule.**
Ask Claude to set up a scheduled task, or open Scheduled in the sidebar.

**I want to protect packages that already exist.**
Put the rule in the task's prompt. A task that checks Controls on weekdays at 9am and writes to a subfolder named for each process can end with:

```text
Skip any walkthrough older than its package, and never overwrite an existing file.
```

**The matrix doesn't use our columns.**
Look in the working folder. The phrase "our standard format" resolves to your real columns and headings when the RCM template and prior-year narrative are there, with no pasting needed. For structure and voice, add an example you like and Claude matches it.

**Step numbers differ between the narrative and the flowchart.**
Request the narrative, matrix and flowchart together in one prompt. That keeps them consistent, with each step number meaning the same thing across the files.